**Swapped in a nearly identical diagram. Close enough for a cache hit?**

*Chatty question, sorry! My cached Claude prompt has a wiring diagram and some instructions. I replaced the picture with a slightly cleaned-up one. Also, does a hit mean I get a recycled answer?*

No to both. A hit in Claude prompt caching needs a 100 percent identical prompt segment, covering all text and all images up to and including the block marked with `cache_control`. A retouched diagram inside that segment is different content, so the request misses the entry that was written earlier.

On your second worry, caching has no effect on output token generation. It lets the API resume from a prompt prefix, and the response you receive is identical to what you would get if prompt caching were not used.